Custom Agent Skills on the Claude API have a workspace-wide sharing scope. These are packages of instructions and resources that you create for Claude and upload through the Skills API, at the `/v1/skills` endpoints. Once a Skill is uploaded, all members of the workspace can access it. Other surfaces, such as Claude Code, follow their own sharing models.